# Decision guide: Claude Desktop on 3P, and which provider

**First question: can the organization use claude.ai or the Claude API?**

These are Anthropic's first-party products. When they are an option, standard Claude Desktop on a Team or Enterprise plan is the simpler deployment, and it receives new features more quickly. Claude Desktop on third-party (3P) is designed for organizations whose security, regulatory, or contractual requirements prevent them from sending data through those products. In 3P mode, the app routes all model inference through a provider that you configure, and that provider also handles billing.

**Second question: how much separation from Anthropic does the provider give?**

Choosing 3P mode does not settle this, because the answer depends on the provider.

- **Google Cloud's Agent Platform or Amazon Bedrock.** The cloud provider processes conversation data in the regions that your configuration allows.
- **Microsoft Foundry.** Anthropic operates the Claude models, and data residency depends on the Foundry deployment type.
- **Claude API, Claude Platform on AWS, or Claude Models on Google Cloud (Anthropic managed).** Conversations are sent to Anthropic.

Two options involve AWS and two involve Google Cloud, and the members of each pair behave differently. Amazon Bedrock processes the data itself, while Claude Platform on AWS sends conversations to Anthropic. Google Cloud's Agent Platform and Claude Models on Google Cloud (Anthropic managed) differ in the same way.

Amazon Bedrock Mantle and any compatible LLM gateway that you operate are also available as inference providers.

**Third question: does the provider limit how settings reach devices?**

Configuration normally arrives through the Enterprise Admin Console, mobile device management (MDM), or a bootstrap server. A deployment whose provider is the Claude API should use MDM or a bootstrap server.